**What does `wait_20261101` do? I saw it in a colleague's `tools` list.**

That is the type of the Claude API's wait tool, used with async tools on models that support them. The entry looks like this:

```json
{ "type": "wait_20261101", "name": "wait", "max_wait_seconds": 600 }
```

After your application answers a slow tool call with a "still running" result, the wait tool gives Claude a way to wait for the real result. Without it, Claude's only options would be checking on the work over and over or ending its turn with nothing to say.

Note who owns the `600`. The API tells Claude the `max_wait_seconds` value but does no enforcement, so your colleague's application has to apply that limit itself.